A strategy lead at a regional insurer is asked by her board whether any major company in their industry has rolled out an AI assistant across its whole staff, and what drew it to the vendor.

Anthropic's Claude enterprise solutions page features Allianz, a large insurance company in EMEA using Claude Platform. Allianz said: "With this partnership, Allianz is taking a decisive step to address critical AI challenges in insurance. Anthropic's focus on safety and transparency complements our strong dedication to customer excellence and stakeholder trust." Alongside the quote, Anthropic reported 90% week-over-week growth in the company-wide deployment, with rapid global adoption. She can present the quotation as Allianz's own view and the growth figure as the number Anthropic published.